At an insurance software firm, Lucas reaches Claude on Google Cloud's Agent Platform through an LLM gateway, using a token from his own script. When the gateway answers `401`, a fresh token gets fetched; when it answers `403`, the script isn't called.

This matches how Claude Code v2.1.318 or later handles `apiKeyHelper`, the setting that runs a command to produce the credential. It reruns the helper when a request through an LLM gateway fails with `401`, but not `403`, and one of these is set:

- `CLAUDE_CODE_SKIP_VERTEX_AUTH` for Google Cloud's Agent Platform
- `CLAUDE_CODE_SKIP_ANTHROPIC_AWS_AUTH` for Claude Platform on AWS
- `CLAUDE_CODE_SKIP_MANTLE_AUTH` for Amazon Bedrock Mantle

Lucas has the first one set. The rerun applies only when the helper's output is the credential Claude Code sends and `ANTHROPIC_AUTH_TOKEN` isn't set.